**Guarding a shared RGB buffer when drawing Zoom video in GTK**

One RGB buffer is touched from two places when Zoom Video SDK frames are drawn with GTK on Linux: `onRawDataFrameReceived` writes the converted frame, and the draw handler reads it. The Zoom plugin's guide `raw-data-vs-canvas.md` protects it with a `std::mutex`, taking the lock shown below in both functions. Drawing itself is reached through the drawing area's `"draw"` signal, hooked up with `g_signal_connect` to a static callback that hands off to the member `on_draw`. This arrangement belongs to the example class `GtkVideoRenderer`.

```cpp
std::lock_guard<std::mutex> lock(mutex_);
```